**I come from systems where projects are just labels for billing. Are Claude Platform workspaces the same, purely organizational?**

They do more than label usage: a workspace is a resource boundary. Each Claude API request runs in exactly one workspace and can reach only the resources that live there. Files created through the Files API, Message Batches created through the Batch API, and Skills created through the Skills API all belong to a workspace. A Skill created in a research workspace, for example, is out of reach for a request running in a product workspace. The exception is organization-level requests, such as Admin API calls that manage workspaces and organization members. Those don't run inside a single workspace.